### What do the compromise commands assume about my setup?

*Before pasting Claude Enterprise MCP tunnel compromise commands into our runbook, I'd like to know which defaults are baked in.*

Unless a step says otherwise, four rules hold:

- **Helm:** commands use `values.yaml` and the name `mcp-tunnel`.
- **Docker Compose:** commands run in the install's deployment directory.
- **Another install name:** that name replaces `mcp-tunnel` in each of the install's steps and commands, including those in linked procedures.
- **Argo CD or `kubectl apply` (Kustomize included):** follow the Helm instructions wherever your tool has none of its own.

For an install named `tools-prod`, the log and stop commands would select on `app.kubernetes.io/instance=tools-prod` instead of `app.kubernetes.io/instance=mcp-tunnel`.